Wealth.com called itself the system of record for the estate and tax positions that advisors' clients actually have, in a quote in Anthropic's Claude for Financial Advisors announcement. It said estate and tax are the layers of a client's plan that have to be exact. According to Wealth.com, that record can answer questions directly inside Claude, "with every figure tracing back to the source document that produced it."